Two routes carry OpenTelemetry data about Claude usage. On one, Anthropic does the sending: spans emitted by the Claude API go to a destination that the organization has set up, which names an observability platform's OTLP endpoint and how to authenticate. On the other, the data leaves your own environment and goes directly to your exporter. Spans on that second route are the ones produced by a Claude SDK.